**We run our Zoom Team Chat project as two services, one for the Team Chat API and one for the chatbot, each with its own `.env`. I assumed that as long as both files exist on the server, configuration can't be why production fails. Is that right?**

No. Having both files in place doesn't guarantee that the right one is read. The team-chat deployment troubleshooting guide in the partner-built Zoom plugin (in Anthropic's knowledge-work-plugins repository) lists "wrong env file loaded at runtime" as a cause of integrations that work locally and fail in production. It ties this risk to split setups and gives this pair as its example:

```
team-chat-api/.env
chatbot-api/.env
```

The guide treats this as separate from missing environment variables or secrets, so confirm which file each service actually loads when it runs.